**Q: Why does crm-autopilot filter Leads on `IsConverted = false` when it looks someone up in Salesforce?**

The filter keeps one person from matching twice. In Salesforce, someone may exist as an unconverted `Lead` rather than a `Contact`, so the `crm-autopilot` skill in Anthropic's small-business plugin searches both objects by email. When a lead is converted into a Contact, the lead's row persists. An unfiltered email search would return that old Lead row beside the Contact it became. Adding the condition `IsConverted = false` on the Lead side limits the results to leads that have not been converted.